When a Ruby application sends Claude API requests through Anthropic's library, the traffic travels over the standard library's `net/http`, and connections are pooled by the `connection_pool` gem. Developers looking for type information or inline documentation will find it in YARD, RBS, and RBI form, all of it included with the Anthropic Ruby SDK.